**Claude for Manufacturing: What the Plugin Covers**

Claude for Manufacturing is the manufacturing plugin listed on the claude.com plugin marketplace. Its listing describes it as a set of "skills for the work a plant actually runs on" and names five kinds of work:

1. Joining a plant's exports and systems into one dataset.
2. Quoting make-to-order jobs from drawings.
3. Writing nonconformances and 8Ds (an 8D is a structured, eight-discipline problem-solving report).
4. Diagnosing breakdowns.
5. Reporting the morning numbers.

Each skill in the plugin has its own name. Those in the listing include `breakdown-diagnosis`, `breakdown-to-next-report`, `custom-connector`, `customer-inquiry-intake`, `daily-production-report` and `data-consolidate`. Several names line up with the five kinds of work: `data-consolidate` with building the single dataset, `breakdown-diagnosis` with machine failures, and `daily-production-report` with the morning numbers.

Skills of this kind depend on plant data, and the listing gives three routes to it. Four named systems work with the plugin once they are connected: Microsoft 365, Oracle NetSuite, Infor M3 and Autodesk Fusion. Any other system is connected through the `custom-connector` skill. When a system has no connector at all, the plugin runs on scheduled file exports from it.

Alongside the skills, the "What's included" part of the listing shows a Fusion connection. That entry carries the label "Sends data to another service."